An on-call engineer sees that the job fetching her company's project label names from Claude has failed. The log says only "400", and she cannot tell one failure from another because the script discards the response body.

For List Project Tag Keys (`GET /v1/organizations/apps/project_tag_keys`) in the Claude Admin API, the specific code is the value of `error.details.error_code` in the response body. Besides the general HTTP errors that any method can return, this endpoint has two such codes:

- `cmek_key_disabled`, with HTTP status 400
- `sandbox_egress_restricted`, with HTTP status 403

She changes the script to log `error.details.error_code` beside the status. The status alone is ambiguous, because a `400` also results from sending a `page` cursor with a different `include_archived` value than the previous request. The Admin API for project tags is in beta for eligible Claude Enterprise organizations.